Data that already sits on a developer's computer can stay where it is during a migration away from Claude Enterprise. That covers the developer's own settings, memory, and local sessions for the Claude Code CLI. The same assumption shouldn't be extended to skills synced from claude.ai or to settings the organization manages, because those behave differently. For the developer's own CLI data, no import into Claude Desktop on a third-party provider (Claude Desktop on 3P) is necessary.